An operations lead at a marketing agency keeps an inventory of every outside service that the team's tools talk to. A media buyer has asked to add a TikTok advertising plugin to Claude, and the lead needs a name and an address for the inventory row.

For TikTok Ads Skills by PaidSync.ai, the Claude marketplace listing supplies both under "What's included". The plugin includes a connector named Paidsync, and that connector connects to `mcp.paidsync.ai`. The connector is the part of the plugin used for working live, as opposed to working from TikTok Ads Manager exports. The lead therefore records the connector as Paidsync and its address as `mcp.paidsync.ai`, alongside the plugin's six TikTok Ads skills.